Deep into a long debugging session with Claude Code, a game programmer suspects that the conversation has grown too large. He would like to look into the problem himself before asking anyone for help.

The command for this is:

```
/context
```

Claude Code 1.0.86 added it, in the changelog's words, "to help users self-serve debug context issues". Two later releases affect whether he can use it and how it counts. Version 1.0.126 enabled `/context` for Bedrock and Vertex, which matters because his studio reaches Claude through Vertex. Version 2.0.8 fixed the command's counting for thinking blocks, so if he works with thinking turned on, 2.0.8 is the release that brought the corrected counting.